A request in a Claude message batch may succeed, fail with an error, be canceled or expire. Code that checks only for success and error leaves the last two cases unhandled. The Anthropic C# SDK gives each outcome of the Message Batches API its own method on a result item's `Result`: `TryPickSucceeded` for success, `TryPickErrored` for an error, `TryPickCanceled` for cancellation and `TryPickExpired` for expiry.

```csharp
await foreach (var item in client.Messages.Batches.ResultsStreaming(batch.ID))
{
    if (item.Result.TryPickSucceeded(out var ok))
    {
        Console.WriteLine($"{item.CustomID} succeeded");
    }
}
```